Support agents at a retail chain stopped receiving a plugin after an update, and the developer who maintains the helpdesk tooling wants to see what the withheld build contains. He assumes a version held back by its content scan is locked away from him as well. It is not. In the Plugins API for Claude Enterprise organizations, `GET /v1/organizations/plugins/{plugin_id}/versions/{version}/content` returns the `.zip` archive whatever the content-scan result, so versions withheld from members can be inspected with the `read:plugins` scope.

The archive arrives exactly as stored. If the plugin is organization-owned and sits in a `manual` marketplace, a downloaded archive can go back up unchanged as a new version through `POST /v1/organizations/plugins/{plugin_id}/versions` (scope `write:plugins`), provided it meets the current upload requirements.